A team starting an enterprise agent project needs to read the input and output data sources of the workstream it is building for, and read-only access is what it should ask for. The request typically goes to business unit IT or a central platform infrastructure team, and it can stall while approvals and sign-offs are collected. Anthropic calls this request "production data access" in the week-one list of "Don't let infrastructure slow down your agent build."